**I thought the Choose a model menu needed a discovery test first, but mine already shows Claude models. Did that change?**

It depends on the version. In Claude Desktop 20.12914.0 or later on third-party (3P), the **Choose a model** menu under the model list in the in-app configuration window lists Claude models by name before you click **Test model discovery**. There are three exceptions where this early listing doesn't apply: Amazon Bedrock Mantle, AWS GovCloud Regions, and a single region of Google Cloud's Agent Platform.

Be careful if you connect through a gateway that uses model names of its own. In that case, run **Test model discovery** and add the models that the test found instead of the ones listed by name beforehand.